The tool runner is the recommended way to build most tool use implementations on the Claude API. It automatically takes care of three jobs: executing tools, formatting their results, and managing the conversation. It takes the place of hand-written code that watches for `stop_reason: "tool_use"`, the Messages API value which indicates that Claude is calling a tool the application needs to run.